Simone manages a commercial cleaning company and wants a site lead who is good with clients. She writes "Strong communicator" on her list of requirements, then realizes she has no idea how to spot it on paper.

The rubric reference of the hiring-screener skill, part of Anthropic's Small Business plugin, uses that exact phrase as a bad example. A criterion has to be checkable against a resume, because vague criteria get scored on impressions. "Strong communicator" is unmeasurable from a resume, and in practice it becomes a proxy for writing polish, which is a proxy for schooling. The reference's better wording is: "Has worked directly with commercial customers on site — scheduling, explaining work, handling complaints." That version gives the reader something to look for and quote. Simone can rewrite her line the same way, naming the client-facing tasks she wants evidence of.